Sometimes a test suite fails because of the current machine. The next step for such a failure has two parts: first run the suite in a place where the tool works, either a terminal outside the sandbox or CI, and then repeat the verification. Claude is told to give this advice when a machine-caused failure is among the reasons for a PARTLY PROVEN or NOT PROVEN verdict from `/code-modernization:modernize-verify`, the verification command of the Code Modernization plugin for Claude Code.